**`scm_connector_connected` and `scm_connector`**

`scm_connector_connected` and `scm_connector` are fields in the `/healthz` body of the Claude Code self-hosted orchestrator, the optional process that starts runners as sessions queue (self-hosted environments are in public beta on Team and Enterprise plans). They describe the SCM connector, a WebSocket connection from the orchestrator to Anthropic's control plane. With the connector configured, `scm_connector` is an object with `connected`, `last_connected_at`, `last_error`, `reconnects`, and `requests_forwarded`. Both fields are `null` when `--scm-connector-host` isn't set. The SCM connector isn't available, so leave its flags unset.